**Array or string for `content` when code made the call?**

*Terse one: which content types can a `tool_result` hold if the caller was code execution?*

Only text, in one of two forms. In programmatic tool calling, the Claude API feature where Claude's code in the code execution container calls your tools, the `content` of the answering `tool_result` must be a plain string or `text` blocks. Image blocks, document blocks and every other content block type are rejected. Structured data still works if you serialize it into a string:

```json
{
  "type": "tool_result",
  "tool_use_id": "toolu_01",
  "content": "[{\"customer_id\": \"C1\", \"revenue\": 45000}]"
}
```